A new events coordinator, Beatriz, is nervous about letting Claude change live Salesforce records. She imagines a loosely worded request wiping out something important, and she has no idea where to find the long record codes that Salesforce uses.

Blackthorn addresses both points in describing Blackthorn Forge MCP, its MCP server that gives Claude tools for Salesforce events. According to Blackthorn, every write is guarded. Deletes require an explicit confirm flag, so removing a record takes a deliberate confirmation.

On the second worry, Blackthorn says the server resolves event names to Salesforce IDs on the user's behalf. It never asks for a raw record ID, and it does not echo internal field names into chat. Beatriz can therefore refer to an event by the name her team uses, and the server matches it to the right ID.